The `zoom-general` skill, a cross-product reference skill in the partner-built Zoom plugin for Claude (GitHub repository anthropics/knowledge-work-plugins), names three prerequisites for building a Zoom integration. First comes a Zoom account on the Pro, Business or Enterprise plan. Second is an app created in the Zoom App Marketplace at marketplace.zoom.us. Third is a set of OAuth credentials, meaning a Client ID and Secret.